**SuperLawyer: A Legal Assistant Built on Claude**

SuperLawyer is a product of Law&Company, a South Korean company in the legal industry that builds on the Claude Platform. Anthropic's customer case study calls it South Korea's first AI legal assistant. Its purpose is to reduce the time lawyers spend on legal research and document preparation while maintaining the high accuracy that sensitive legal work requires.

Law&Company evaluated multiple AI models before selecting Claude, and it based the choice on Claude's performance in Korean legal documentation and on its technical capabilities. CEO Bon-hwan Kim gave the company's view: "Claude demonstrates exceptional capabilities in generating Korean legal documents. Its advanced knowledge and understanding of legal matters, combined with extensive training in Korean enables it to outperform other models in producing high-quality legal writing." The case study attaches no model version to this assessment. The one version it names is Claude 3.5 Sonnet, which SuperLawyer adopted among its recent improvements.

The product's architecture is not tied to a single model. Law&Company designed it to accommodate various AI models, to allow easy updates to system prompts, and to support experiments with different data implementations. Developing that architecture took significant effort at the start, but implementing Claude inside it proved straightforward. The team continued to fine-tune Claude's system prompts to meet its own performance standards.

Within SuperLawyer, Claude is used for five kinds of legal work:

- legal research and precedent analysis
- document drafting and creation
- case law summarization
- document-based conversation
- regulatory compliance checking